**Q: I'm new to prompting Claude and my results are hit or miss. Is there one change that tends to make a big difference?**

Be specific about what you want. It is one of the most effective ways to improve the results you get from Claude. Any detail your prompt leaves open is left to the model's interpretation, and its choice may not match what you had in mind.

Claude Academy's Claude with Amazon Bedrock course teaches two ways to close those gaps. You can add clear guidelines that describe the output, such as "keep under 1,000 words," or you can add steps for Claude to follow, such as "outline a pivotal scene that reveals the talent" in a story prompt. Both direct Claude toward the kind of output you're looking for.